**Q: I was about to set `allowed_callers` to `"code_execution"` on my bash tool. Is that plain string fine?**

No, the undated string isn't one of the accepted values, and the field takes an array. On beta Messages API tool definitions such as `bash_20241022` and `web_fetch_20250910`, the optional `allowed_callers` array accepts four values:

- `"direct"`
- `"code_execution_20250825"`
- `"code_execution_20260120"`
- `"code_execution_20260521"`

Each code execution value includes its date suffix, so write it out in full:

```json
{
  "type": "bash_20241022",
  "name": "bash",
  "allowed_callers": ["direct", "code_execution_20260521"]
}
```

A `BetaCodeExecutionTool20250522` definition exists too, but `allowed_callers` has no matching 20250522 value. Because the field is optional, a tool definition can also omit it.